**Prompts that adjust behavior after leaving Claude Opus 5.5**

Asking for full detail helps in the rare case where output is too clipped for work such as legal review. Requesting progress updates helps when users of a coding agent need to see a plan before tool calls begin. Telling the model to keep research focused helps when extra reading through search or document tools raises costs. Use these instructions in fresh conversations, which avoids editing earlier turns. Each one targets a difference in the working style of Claude Opus 5.6, which compared with Claude Opus 5.5 writes more concisely, might read more, and might act before stating its plan.